Two bugs survive the first round of testing after a photo lab moves its order-sorting agent to `computer_toolset_20260801`, Claude's computer use toolset. Asked to skip ahead twelve thumbnails, the agent advances by one. On the lab's biggest display, captures come back refused.

The first bug is in the keyboard handler. The `key` member accepts an optional `repeat` count from 1 to 100, and code that ignores unfamiliar fields presses the key a single time. The handler has to read `repeat` and honor it.

The second is about size. The toolset rejects a screenshot or zoom image beyond the model's image limits and does not downscale it. Models that support the toolset accept up to 2,576 pixels on the long edge and 4,784 visual tokens. The application shrinks each image before returning it and keeps the scale factor, so that Claude's coordinates can be mapped back onto the real screen.